Which identifier an AWS developer uses for Claude Fable 5.2 depends on the service that receives the request. If the request goes through Amazon Bedrock, it must use the `bedrock-runtime` endpoint, because no other Bedrock endpoint offers this model, and it needs an inference profile ID. One example of such an ID is `global.anthropic.claude-fable-5-2`. The shorter `claude-fable-5-2` is the ID on the other AWS offering, Claude Platform on AWS.